Suppose a company wants its staff using Claude Code and Claude on the web, wants billing handled centrally, and does not want to set up any infrastructure first. One subscription to Claude for Teams or Claude for Enterprise meets all three wishes. That combination is the reason these two plans are recommended for most organizations that deploy Claude Code, ahead of the Anthropic Console and the cloud provider routes.